ISO 27001 and SOC 2 Type II are both held by the company behind one document management plugin for Claude, according to that company's marketplace listing. On storage, it names a choice between its own data center in the EU and BYOS, its term for keeping documents on the customer's own server or network-attached storage (NAS). The company making these statements is PaperOffice.